**Web search in Claude and multiple sources**

Web search in the Claude apps is able to draw on more than one page. When a user requests multiple sources, Claude can gather information from various places and synthesize it into a comprehensive view, with citations in the response. This applies to the models that support the feature, including Opus 5.5, Sonnet 5.5 and Fable 5.2. Members of Team or Enterprise organizations can use it once an Owner or Primary Owner has enabled web search under Organization settings > Capabilities.